**Q: My MCP App stopped starting in Claude. `app.connect()` rejects with an invalid params error. The only change was the second argument of my `App` constructor:**

```js
{ availableDisplayModes: ["inline", "sidebar"] }
```

The cause is `sidebar`. The `availableDisplayModes` list declares the display modes that your view supports, and the MCP Apps SDK defines only `inline`, `fullscreen`, and `pip`. When the list contains a value that the SDK doesn't define, `ui/initialize` fails with an invalid params error, `app.connect()` then rejects, and the view doesn't start. The bad value isn't skipped, even with a valid one beside it.

Claude uses `fullscreen` for the side panel as well as for full screen, so a view that works in both modes should declare:

```js
{ availableDisplayModes: ["inline", "fullscreen"] }
```